Printing Claude's answer from a Messages API call means looping over a list and picking out the text blocks, which have the form `{"type": "text", "text": "..."}`. The response holds that array of blocks, rather than a single string, in its `content` field. With the Anthropic Python SDK:

```python
import anthropic

client = anthropic.Anthropic()

message = client.messages.create(
    model="claude-opus-5-6",
    max_tokens=1000,
    messages=[{"role": "user", "content": "Explain how a heat pump works."}],
)

for block in message.content:
    if block.type == "text":
        print(block.text)
```